Bucket selection for Enterprise Frontier Safeguards (EFS, beta) on Claude Platform on AWS creates two lasting commitments. After you save a bucket under **Safety Case and Transcript storage**, that setting can't be cleared while the workspace is on EFS. Once a workspace uses the bucket, it is tied to the organization and its storage destination can't be deleted, so treat the tie as permanent. Ask your Anthropic account team first if you want to move to another bucket. Do the same before connecting a different bucket after the Claude Console refuses yours.